A hospital-supply distributor rebuilds its order-classification service every night from a dependency list with no version limits. The service uses the Anthropic Ruby SDK to call Claude Opus 4.6 on Amazon Bedrock's `bedrock-runtime` endpoint. The maintainer wants to be sure a future rebuild won't quietly break it.

Pinning the SDK protects against this. The newest Anthropic SDK sends API version `2026-10-21` by default, and models numbered 4.6 or lower don't support that version on Bedrock; such requests can fail with a 400 error. A project that calls these models should hold the SDK at the version it uses today. A fresh setup should install the last major version before `2026-10-21`. The pin belongs wherever the install happens, so that a later install cannot upgrade it. In Ruby, that place is the Gemfile:

```bash
# Gemfile
gem "anthropic", "~> 1.0"
gem "aws-sdk-bedrockruntime"
```